A developer looking up the type, default or common errors of a slash command's YAML frontmatter field, or deciding when to use one, will find the complete specifications, with examples and validation, in frontmatter-reference.md. Questions specific to Claude Code plugins go to a different file. How plugin commands are discovered and organized, how to use the `${CLAUDE_PLUGIN_ROOT}` environment variable, the configuration, template and multi-script patterns, integration with agents, skills and hooks, and validation and error handling are all in plugin-features-reference.md. Both files belong to the plugin-dev toolkit's command-development skill.